**Porting a Managed Agents client from Python to Java. `async_tools` doesn't look like Java naming. What's it called there?**

In the Java SDK it's `asyncTools`, and the PHP SDK uses the same spelling. The C# and Go SDKs write it as `AsyncTools`. This is the session field in Claude Managed Agents (beta) that lets the agent keep working while tool calls run, set when you create the session.

The port will hit one more renamed field. Tool call events carry `evaluated_permission`, and a value of `ask` means that the call needs your confirmation.

| Field | Java, PHP | C#, Go |
| --- | --- | --- |
| `async_tools` | `asyncTools` | `AsyncTools` |
| `evaluated_permission` | `evaluatedPermission` | `EvaluatedPermission` |